**Prompt verdict timeout (ms)** and **File verdict timeout (ms)** are separate time budgets in Inference hooks (Claude Enterprise) for a verdict from your AI security server. Both accept 1 to 10,000ms. The prompt timeout defaults to 5,000ms, and the timeout for the beta file checks defaults to 10,000ms. Each budget covers the entire exchange, which for files includes sending the file frame. A verdict slower than its budget counts as an unreachable server. Set the prompt timeout to the lowest value your server can reliably meet.